The morning after an insurance brokerage switched on automatic account creation from OneLogin, messages reach Noor, the identity admin: several colleagues can't sign in to Claude, although they have been provisioned.

Login failures after provisioning point to an SSO/SCIM email mismatch as the thing to check. With OneLogin as Claude's identity provider, SAML carries the single sign-on (SSO) login and SCIM provisions the accounts, and both must send the same email value.

Noor compares two places in the Claude app in OneLogin. In the **Parameters** tab, the field named `email` should have the value Email, OneLogin's Email field for the person. In **Entitlements**, part of the SCIM provisioning setup, the email attribute should map to that same field. This check concerns Enterprise plans and eligible Console organizations, the only ones where SCIM provisioning is available.